A blank widget in a Code session of Claude Desktop on 3P (19.9903.0 or later, on the device or in WSL) can mean that it needs a host it isn't permitted to reach. An MCP App from a server connected by Claude Code itself loads from a public website only when the widget names the site and `allowedEgressHosts` allows it. Leaving that key unset has two possible outcomes. Where doing so turns on the sandbox, no website is reachable for the widget; where the device has just the local configuration file, every public website the widget names is reachable.